Rail enthusiasts stitch side views of whole trains into 4000×500 px strips, and a hobby site asks Claude to mark where each wagon begins. Its developer needs the size Claude shrinks these strips to.

For a shape this stretched, the edge limit decides. Claude allows neither side of an image to exceed 1,568 px on standard-resolution-tier models or 2,576 px on high-resolution-tier models. Keeping the aspect ratio, the strip becomes 1568×196 or 2576×322 respectively. Both sizes fall well inside the separate visual token limit (1,568 and 4,784 tokens, counted as `⌈width / 28⌉ × ⌈height / 28⌉`), and Claude's coordinates refer to those resized pixels.

The shortcut does not carry over to the site's ordinary station photos. The edge limit sets the final size only for elongated images such as panoramas or tall phone screenshots; nearly all photos and screenshots are sized by the token limit.